# Code review: a streaming client that uses server-side fallback

This review covers a chat service that streams responses from the Claude API with server-side fallback, the beta (`server-side-fallback-2026-07-01`) in which a refused request is retried on another model. The author's handling rules, in pseudocode:

```text
1. answering model  = the model named in message_start
2. fallback happened = the response contains a fallback block
3. on refusal        = show an error, since the API already retried
4. on rate limit or overload error = no retry, since fallbacks is set
```

**Rule 1 records the wrong model.** When the fallback happens partway through a stream, `message_start` has already gone out naming the requested model. Take the model from `to.model` on the last `fallback` block instead.

**Rule 2 misses some turns.** Sticky routing can send a turn straight to the fallback model. No model declines on such a turn, so no `fallback` block appears even though the fallback model answered. The `fallback_message` entry identifies it.

**Rule 3 assumes a retry that may not have happened.** If the refusal lands while a tool-use block is open in the stream, the API doesn't retry it. The client should send the retry itself and redeem the fallback credit.

**Rule 4 drops recoverable requests.** Setting `fallbacks` doesn't cover capacity errors, because only a safety classifier's refusal triggers a fallback. Rate limit and overload errors reach the client and need its normal retry logic.